The per-session cap on memory stores in Claude Managed Agents is 8. A memory store (public beta) is a workspace-scoped set of small text documents that persists across sessions, and each one is attached as an entry in the session's `resources[]`. Using more than one suits memory whose slices have different owners or lifecycles. A session might mount a read-only shared-reference store together with a read-write per-user store. Another arrangement keeps one store per end-user, team or project while all of them share a single agent config.